"Model always thinks" describes the Claude API error raised when a request tries to turn thinking off on a model that has no off setting. It is a 400 `invalid_request_error`:

```text
"thinking.type.disabled" is not supported for this model. Use "thinking.type.adaptive" and to minimize thinking, set "output_config.effort" to "low".
```

Sending `"between_tools"` instead does not help. Such a model returns the same wording with `between_tools` named in place of `disabled`, as Claude Sonnet 5.6 does.